**Q: Is Coupler.io something I can add to Claude, or does it only work on its own?**

You can add it to Claude. Coupler.io has a listing among the plugins in the Claude marketplace, and that listing includes an "Add to Claude" link. Its tagline reads "Access business data from hundreds of sources," which summarizes the purpose of the plugin: once added, it links Claude to your Coupler.io data flows so that business data can be analyzed inside Claude. Besides the tagline and the link, the marketplace entry gives a short description of the plugin and names the tools that it provides.